**Decision Guide: Matching a Front-Office Need to a Claude Use Case**

For portfolio managers and deal partners, Anthropic's guide "The AI Investment Firm" names five main use cases of Claude: a morning brief ranked by exposure, answers about positions and portfolio companies, what-if scenarios in the analyst's model, completeness checks on diligence files, and dashboards on demand. Three of them are matched here to the need that prompts them.

**If you need a fact about the book or the portfolio,** ask it in plain English in Claude Enterprise. The guide's sample questions are "What's my beta-adjusted net in European cyclicals?" and "Which portfolio companies are behind plan this quarter?" As the guide describes it, Claude answers inside a project scoped to your team, with context drawn through connectors from the firm's position, portfolio and risk systems.

**If you need a view to explore,** request a dashboard. The guide has portfolio managers asking Claude for interactive dashboards built on the firm's connected data. Its examples are cross-asset moves around an event and a roll-up of portfolio-company metrics.

**If an idea or a deal has yet to reach committee,** use the completeness check. Claude reads the diligence file prepared by the associate against the firm's checklist and past deals, then lists the items that are missing, thin or unsupported. That list is the starting point for the partner's review.

The other two use cases serve different needs. The morning brief ranks overnight updates by exposure, and what-if scenarios are run in the analyst's model.